**Naming the host explicitly when creating a Zoom meeting**

For S2S (server-to-server) use, the host user is passed explicitly, and that value goes into the URL path of `POST https://api.zoom.us/v2/users/{hostUserId}/meetings`. Authorization is a bearer token fetched from a central token broker, and the request body carries `topic`, `type: 2`, `start_time` and `duration`.

```ts
type CreateMeetingInput = {
  idempotencyKey: string;
  hostUserId: string; // explicit user for S2S
  topic: string;
  startTime: string;
  duration: number;
};
```

This input feeds `createMeetingCommand`, an example in the Zoom plugin's distributed meeting reference in the anthropics/knowledge-work-plugins repository.